**Q: My monitor is huge. Will the Anthropic Python SDK shrink screenshots for me? And can `zoom` just crop the screenshot I already took?**

The answer to both is no. The SDK never resizes an image that a computer toolset driver returns, and the API rejects an image that is over the model's image limits. Your `BetaAbstractComputerToolset20260801` subclass, the driver for the beta `computer_toolset_20260801`, has to return a `BetaScreenshotResult` that already fits, so do any scaling in your own `screenshot` method.

For `zoom`, capture the requested region at display resolution. Don't cut it out of the scaled screenshot. The zoom image is subject to the same limits, because the SDK doesn't resize it either.